Claude for Google Workspace, once installed, is launched from the Extensions menu. In any Google Docs, Sheets, or Slides file, go to Extensions > Claude > "Open Claude." On first use, Google displays the permissions Claude needs; review them and click "Allow." Next, sign in with a Claude account in the sidebar and, if wanted, enable connectors. A first prompt could be "Summarize this document in five bullets." The extension is in beta for Pro, Max, Ultra, Team, and Enterprise plans.